**Most of our Google Cloud resources aren't in `us-east5`. Can the bucket for Claude's Sealed Safety Data sit with them, and is there a downside?**

It can, provided that your region appears in the **Google Cloud region** list of the **Connect storage** dialog in the Claude Console. Customer-owned storage for Enterprise Frontier Safeguards (beta) accepts any region on that list for a Google Cloud Storage bucket. It has to be a single region, not a dual-region or multi-region.

The possible downside is cost. Anthropic reads and writes your bucket from `us-east5`, which is why it recommends that region, and a bucket somewhere else can affect your network transfer costs. If you register through the Admin API with a region that isn't supported, the request fails with `unsupported_region`.